A monorepo maintainer dispatches background work from agent view, the Claude Code session list that `claude agents` opens and that launched as a Research Preview in 2.1.139. He wants those background sessions to get an extra directory, his MCP configuration, and a chosen model, without adjusting each one by hand.

Claude Code 2.1.142 (May 14, 2026) added eight `claude agents` flags to configure dispatched background sessions:

```
--add-dir
--settings
--mcp-config
--plugin-dir
--permission-mode
--model
--effort
--dangerously-skip-permissions
```

He supplies the ones he needs when he starts `claude agents`. For his case these are `--add-dir` for the extra directory, `--mcp-config` for the MCP configuration, and `--model` for the model. The remaining flags cover settings, a plugin directory, permission mode, effort, and skipping permissions.